# Token lifetimes in Zoom OAuth

An access token is the credential that an app presents on each Zoom REST API call, and it is short-lived. According to the authentication-flows guide in the partner-built Zoom plugin, part of Anthropic's knowledge-work-plugins GitHub repository, the token lasts 1 hour in each of the four supported OAuth flows.

The flows diverge on refresh. For Authorization Code, Authorization Code + PKCE and Device Code, the guide adds a refresh lifetime of 15 years. Those are also the three flows that involve a person: the two Authorization Code variants use a user consent flow, and Device Code has the user enter a code on a separate device. Server-to-Server OAuth needs no user interaction, and the guide lists no refresh lifetime for it.

In the Server-to-Server flow, the one-hour limit appears in the token response itself. The guide's example JSON carries `expires_in` with the value 3600, counted in seconds, next to `access_token`, `token_type` ("bearer"), a space-separated `scope` list and `api_url` ("https://api.zoom.us").

The guide's `ZoomS2SAuth` class, offered in Node.js and Python and given the account ID, client ID and client secret, turns that number into a caching rule. On receiving a token, the Python version stores it with its expiry time:

```python
self.token = data['access_token']
self.token_expiry = time.time() + data['expires_in']
```

On later calls it checks the cache first:

```python
if self.token and time.time() < self.token_expiry - 60:
    return self.token
```

The cached token is reused until 60 seconds before expiry. With `expires_in` at 3600, that comes to 3540 seconds of reuse, after which the class requests a new token automatically.